The same product announcement appears in a chat thread, a forwarded email and two documents, one of them months old. Sunniva, a technical writer, wants one answer with the repeats removed, and some sense of how far to trust it.

That work belongs to Knowledge Synthesis, one of the three skills in Anthropic's Enterprise Search plugin. The skill combines results from multiple sources into coherent answers. It deduplicates cross-source information, which addresses the announcement showing up in several tools. It attributes sources, so Sunniva can see where the information came from. It scores confidence based on two criteria, freshness and authority, and freshness bears on that months-old document. When a search brings back a large result set, the skill summarizes it. The plugin's other two skills, Search Strategy and Source Management, handle forming the queries and managing the connected tools.